**Anthropic Java SDK 2.50.0**

Version 2.50.0 of the Anthropic Java SDK came out on 2026-07-22 and focused on Claude Managed Agents. It added support for model effort, for initial session events, and for threads delta streaming. Event delta streaming for Managed Agents was an earlier addition, made in version 2.47.0 on 2026-06-30.